**The `approle` and `token_file` Vault login methods**

`approle` and `token_file` are two of the HashiCorp Vault login methods in the `secret_store` settings of a self-hosted Claude Managed Agents server. `approle` works with Docker Compose, on a host, or with the server Helm chart. The server logs in with `role_id` and with a secret ID that it reads from the path in `secret_id_file`:

```yaml
  approle:
    role_id: <role-id>
    secret_id_file: /run/vault/secret-id
```

`token_file` serves any other Vault login method. Vault Agent runs beside the server and writes its token to the named file:

```yaml
  token_file: /run/vault/token
```